Zero matches and a failed search are different outcomes when Claude looks through deferred tools in the Claude API. If Claude searches for a calendar tool and the catalog holds none, no error is raised. A developer who wants to log these misses, perhaps to learn which tools are lacking, should look for an empty list of discovered tools in an otherwise normal result. For the server-side tool search tool, that list is the `tool_references` array of the `tool_search_tool_search_result` object.